`agent_toolset_20260401` is the toolset that the webhook-demo agent in anthropics/claude-quickstarts is required to list under `tools` in its frontmatter:

```yaml
tools:
  - type: agent_toolset_20260401
```

It has to be this toolset because it is the one that the SDK runners and `ant beta:worker run` serve from inside the self-hosted sandbox. A server-default toolset does not work as a substitute: it includes tools the runner does not own, and the session stalls waiting on them.